**Q: Claude Code adds a line about itself to my commits and PRs. Is that all-or-nothing, or can I edit the pieces?**

Each piece has its own control under the `attribution` setting, which customizes the attribution Claude Code adds to commits and pull requests:

- `attribution.commit` changes or hides the trailer added to commits.
- `attribution.pr` changes or hides the attribution line in pull request descriptions.
- `attribution.sessionUrl` omits the claude.ai session link from cloud and Remote Control commits.

You could, for instance, reword the commit trailer and hide the pull request line. All of these keys go in any settings file: user (`~/.claude/settings.json`), project (`.claude/settings.json`), local (`.claude/settings.local.json`), or the managed settings your organization deploys.